After a reorganization, a legal operations manager has a list of updates: a new lead on several matters, a different rhythm for checking in with outside firms, and a switch of calendar tools. She needs to know where Anthropic's litigation-legal plugin, part of the claude-for-legal repository, keeps each one.

The practice profile sorts them into three groups:

- **People** holds matter leads, the in-house team, outside counsel by matter type and the escalation chain.
- **Workflow** holds matter workspaces, the portfolio log, OC (outside counsel) status cadence and legal hold refresh cadence.
- **Integrations** holds the status of document storage, e-filing, calendar and Slack, plus fallbacks.

The new lead belongs under people, the check-in rhythm under workflow and the calendar under integrations. She runs `/litigation-legal:customize` and makes the edits individually, since the skill takes one change at a time.